The `section` field, with values such as `identity_access`, is the one field by which controls in a Compliance API Security posture response can be grouped. Counting by it works. The resulting rows differ from those on the Security posture page, which groups controls by product and does not form its groups from sections alone. The page's groups therefore cannot be rebuilt from the response.